**Q: Managed Agents beta: how do I control whether tool calls need sign-off?**

Use the toolset's default `permission_policy`. In Anthropic's beta Managed Agents API, this field belongs to `BetaManagedAgentsAgentToolsetDefaultConfigParams`, the default configuration for all tools in a toolset, and it controls whether tool calls are auto-approved or require confirmation.

The policy is one of three types: `BetaManagedAgentsAlwaysAllowPolicy`, `BetaManagedAgentsAlwaysAskPolicy` or `BetaManagedAgentsAutoPolicy`. On that object the field is optional and can also be null. It answers a different question from the neighboring `enabled` field, which determines whether the tools are enabled and available to Claude by default.